**Sizing, platform and roles for Claude apps gateway on Fargate**

To run Claude apps gateway for Claude Code users on ECS Fargate, the worked AWS example (a starting point to adapt, not a supported production deployment) gives the task `cpu` `"1024"` and `memory` `"2048"` on an `X86_64` and `LINUX` runtime platform. Networking is `awsvpc`, and `requiresCompatibilities` is `["FARGATE"]`. The execution role is `claude-gateway-execution` and the task role is `claude-gateway-task`. A single container called `gateway` exposes port 8080 and logs through the `awslogs` driver. These values form the task definition family `claude-gateway`, which is saved as `claude-gateway-task.json` and registered this way:

```bash
aws ecs register-task-definition --cli-input-json file://claude-gateway-task.json
```